To save tokens, a developer building a warehouse assistant wrote a small router that swaps in a different set of tools for each turn. Her prompt cache hits dropped, because on the Claude API a new set of tools changes the cached prefix and incurs a new cache write.

The Claude API's tool search tool handles this need. She keeps one tool list and marks the tools not needed on every turn with `defer_loading: True`. Only the tool search tool and the tools she leaves un-deferred are rendered into the prefix, the input that precedes the conversation. Claude loads the deferred tools by name when it needs them, and the prompt cache is preserved.

Savings are modest with around a dozen tools. Finding deferred context can itself consume tokens, so she should compare cost per task on her own eval.